`ConsoleSpanExporter` prints OpenTelemetry spans to the console, including the spans that the Anthropic TypeScript SDK creates. It is passed as the `exporter` of a `SimpleSpanProcessor`, and that processor goes in the `spanProcessors` array of a `TracerProvider`. All three are imported from `@opentelemetry/sdk-trace`. Register the finished provider before the first call to be traced.

```typescript
import { trace } from "@opentelemetry/api";
import {
  ConsoleSpanExporter,
  SimpleSpanProcessor,
  TracerProvider,
} from "@opentelemetry/sdk-trace";

const provider = new TracerProvider({
  spanProcessors: [new SimpleSpanProcessor({ exporter: new ConsoleSpanExporter() })],
});
trace.setGlobalTracerProvider(provider);
```